Exam scores 12 points higher than ever before were what Jeff Rubin reported for his class at Syracuse University after he changed how students practiced. He took the result to show that the earlier trouble lay in his use of the tool and not in the tool. The change replaced multiple choice with typed definitions: a student receives a term, writes what it means, and learns what was right and what could be stronger. The grading, based on words Rubin actually said in class, is done by Claude, which he also used for the redesign.